**Two things to settle before marking a tool call as running**

Replying to a tool call with a `tool_result` block whose `status` is `"running"` relies on the Messages API's async tools, released December 9, 2026. The first question is whether your platform and model support them, since support varied by both. The second is whether your SDK has the types, which came only with the latest SDK version. For the model question, code running against the Claude API could look the model up in the Models API and read `capabilities.async_tools.supported`.